**Q: What has to be in the body of an MCP `subscriptions/listen` call? I'm new to the schema.**

SEP-2575 ("Make MCP Stateless", Final, created 2025-06-18) defines `SubscriptionsListenRequest` for the Model Context Protocol. Its params have two parts. The `_meta` object carries the protocol version, client info and client capabilities, and the required `notifications` object lists what you want to receive. In TypeScript:

```ts
export interface SubscriptionsListenRequest extends Request {
  method: "subscriptions/listen";
  params: {
    _meta: {
      "io.modelcontextprotocol/protocolVersion": string;
      "io.modelcontextprotocol/clientInfo": Implementation;
      "io.modelcontextprotocol/clientCapabilities": ClientCapabilities;
      // ... other meta fields
    };
    notifications: {
      toolsListChanged?: boolean;
      promptsListChanged?: boolean;
      resourcesListChanged?: boolean;
      resourceSubscriptions?: string[];
    };
  };
}
```

The fields inside `notifications` are optional, but the object itself is not. This schema is the version accepted in the SEP, and the current MCP specification takes precedence.